If a deployment exports both `ANTHROPIC_API_KEY` and `ANTHROPIC_AUTH_TOKEN`, and the code once stripped `X-Api-Key` so that only the token went out, the upgrade to Claude API version `2026-10-21` changes the result. A client with no credential in code now picks the key. For the Python, TypeScript, Go, PHP and Ruby SDKs, delete the header-stripping code outright, since dropping `Authorization` would remove the token, and make the token the client's single credential. In TypeScript that is `authToken`:

```typescript
const client = new Anthropic({ authToken });
```